# Worked example: sorting Zoom recording files and parsing the captions

The Zoom plugin in Anthropic's knowledge-work-plugins GitHub repository is partner-built. Its Recording & Transcription use case deals with downloading cloud recordings and accessing automated transcripts via webhooks and the REST API, whether for archival, compliance or further processing. This example follows one `recording.completed` webhook into further processing.

Suppose the payload's `recording_files` list holds four files. The guide's example sorts them by `file_type`:

| `file_type` | Content | Label passed to `saveFile` |
|---|---|---|
| `M4A` | Audio-only recording | `'audio'` |
| `MP4` | Video, including audio | `'video'` |
| `TRANSCRIPT` | JSON transcript | `'transcript'` |
| `VTT` | WebVTT caption file | `'captions'` |

According to the guide, the VTT file comes with the webhook. Its simple parser turns the text into cues, each a timed piece of text:

```javascript
function parseVTT(vttContent) {
  const lines = vttContent.split('\n');
  const cues = [];
  let currentCue = null;

  for (const line of lines) {
    if (line.includes('-->')) {
      const [start, end] = line.split(' --> ');
      currentCue = { start, end, text: '' };
    } else if (currentCue && line.trim()) {
      currentCue.text += line + ' ';
    } else if (currentCue && !line.trim()) {
      cues.push(currentCue);
      currentCue = null;
    }
  }

  return cues;
}
```

Take a made-up input of four lines: a timing line containing ` --> `, then `Good morning.`, then `Let us begin.`, then a blank line.

1. The timing line opens a cue, with the text before the arrow as `start` and the text after it as `end`.
2. Each non-empty line is appended with a trailing space, so `text` becomes `'Good morning. Let us begin. '`.
3. The blank line closes the cue: it is pushed to `cues` and `currentCue` returns to `null`.

The function returns an array holding one cue.